Sam, an engineering manager, set up a webhook that asked a long-running Claude Code session for a summary each morning. After an update it returned only a brief refusal. He tried sending the same command from his own chat thread and got the refusal again.

The command is `/recap`, and Claude Code 2.1.284 (September 28, 2026) changed where it could come from. It began declining with a short notice when it arrived relayed from a chat thread, the user's own included, or from a routine or webhook. Both of Sam's attempts fell in that group.

It ran as before when typed in the terminal, the Claude apps, Remote Control, `-p` or an SDK host. Sam can get his summary by entering `/recap` through one of those, such as the terminal.